Shared cached content raises the chance of prompt cache hits in Claude's Message Batches API. Two practices follow from that. Every Message request in the batch should include identical `cache_control` blocks, the markers that select content for caching, and the requests should be structured to have as much cached content in common as possible. A typical layout repeats the same system messages and the same long document in each request. Hits stay best-effort even so.